Priya runs the build pipeline for her company's collection of claude.ai plugins. Her script zips the collection and uploads it for a pre-release check, and she wants its failure branch to recognize the errors particular to that call.

The call is Validate Plugin Marketplace Archive in the Claude API, `POST /v1/organizations/plugin_marketplaces/validate_archive`, which checks whether a zipped plugin marketplace would synchronize into claude.ai. It has two error codes of its own:

- `unsupported_charset`, returned with HTTP status 400
- `sandbox_egress_restricted`, returned with HTTP status 403

Priya adds one case for each code and keeps a fallback case, because the general HTTP errors can also come back. The endpoint belongs to the Plugins API, which is available to Claude Enterprise organizations only. Claude Platform (Claude Console) organizations and organizations with HIPAA readiness enabled cannot use it.